**Q: How does Canva get consistent results from Claude when design style matters so much?**

Canva's product managers and designers rely on Claude's Projects feature. As Anthropic's customer story describes it, they use Projects to maintain context about product design styles, principles and philosophies, creating reusable workspaces that produce consistent outputs. The feature has also allowed teams to build design knowledge repositories for Claude. Samantha Garrett, who heads Canva's internal AI Solutions team, pointed to an effect on employees who are not designers: "It's enabling people from non-design backgrounds to express concepts in a completely new way."